**What's the very first thing to run when removing self-hosted Claude Managed Agents from Kubernetes? I was about to type `helm uninstall`.**

Hold that command until the sandboxes are gone. `helm uninstall` doesn't stop the sandboxes that the dispatcher made for sessions, and they lose their network access. Once you've saved any files and keys you need, and permanently turned off automated sync if a tool such as Argo CD manages the deployment, stop the dispatcher and delete the sandbox objects:

```bash
kubectl -n cma scale deployment/cma-dispatcher --replicas=0
kubectl -n cma delete sandboxwarmpools --all
kubectl -n cma delete sandboxclaims --all
```

GKE clusters need one more command:

```bash
kubectl -n cma delete sandboxes --all
```

The charts come off after the sandboxes, their pods, and their volumes have disappeared.